**Display & Video 360 by Markifact: What the Plugin Covers**

Display & Video 360 by Markifact is a plugin listed in the Claude marketplace on claude.com. Its listing opens with the sentence "Create, manage and report on DV360 in Claude," where DV360 is the short form of Display & Video 360. The component that does the work is named in the listing as Markifact's Display & Video 360 MCP, and the capabilities that the listing claims for it line up with the three verbs in that opening sentence.

*Create.* The listing says that the MCP builds three kinds of DV360 objects: campaigns, insertion orders and line items.

*Manage.* Five things fall under management, according to the listing. They are budgets, pacing, targeting, channels and keyword lists.

*Report.* The third capability is stated in two words: the MCP "pulls reports."

Read together, the three groups describe a plugin whose work goes beyond retrieving information. Building a line item adds something to DV360, managing a budget or a keyword list deals with settings there, and pulling a report brings information back to the user. All three kinds of work are offered from within Claude, so a person using the Markifact plugin can ask for a new insertion order, a pacing adjustment or a report in the same place. These capabilities are the marketplace listing's own description of the plugin.